# Rollout guide: adopting `closed` mode, question by question

This guide covers self-hosted Claude Managed Agents on Kubernetes. Setting `egress.mode: closed` in `cma-values.yaml` restricts sandbox pods, where agent commands run, to your servers and the dispatcher.

**Is the sandbox chart already installed?** If not, run the ordinary `helm install` with the edited file. If it is, let running sessions finish and copy the files you need, since all `/workspace` files are deleted for good. Remove the sandboxes of earlier sessions, then run:

```bash
helm upgrade cma kubernetes/chart --namespace cma -f cma-values.yaml --wait
```

**Do new sandboxes refuse to start?** They can still connect to something that should be blocked. Two frequent reasons are a network plugin that doesn't enforce policies for that address's IP version, IPv6 included, and a network policy or host firewall rule of yours that needs to exclude sandboxes.

**Is the logged address a DNS server?** These are all tried on TCP port 53 in `closed` and `gateway` modes:

* `169.254.169.254` is Google Cloud's DNS.
* `169.254.169.253` and `fd00:ec2::253` are Amazon VPC's DNS.
* `168.63.129.16` is Azure's DNS.
* `169.254.10.10` and `169.254.10.11` are LocalDNS on Azure Kubernetes Service (AKS).
* `169.254.20.10` is NodeLocal DNSCache.

The last two entries are node DNS servers, and the remedy is to turn them off.

**Do sandboxes start cleanly?** Data can leave even so. For instance, code carrying its own key or token for your server can save data on it. Confirm that pings are blocked and that sandboxes are off cluster DNS before agents take on real work.